Average handling time measures how long a support ticket takes to resolve, counted from start to finish. It is among the common success criteria for evaluating ticket routing with Claude, and it can be useful for routing done without an LLM as well. Efficient routing can shorten it significantly. Many organizations try to keep it under 24 hours for non-critical issues, although benchmarks differ widely by industry and by complexity.